`precondition` is an argument of `client.beta.memory_stores.memories.update` (Claude API Python SDK) that provides optimistic concurrency for Managed Agents memory stores, the public-beta collections of text files that persist across sessions. With it, code can read a memory, modify the text and write it back without clobbering a concurrent writer. One precondition type is supported: `content_sha256`.